Subtext, a session replay product for agents, works with Claude Code or any MCP-compatible agent. Users bring their own agent harness, and Subtext supplies the session context. It has a code-first install, self-serve signup and usage-based pricing, together with a free tier that its Claude marketplace listing calls "generous."